`.list` and `.retrieve` are the two read methods under `client.beta.organization.spend_limits.increase_requests` in the Python SDK (beta). They return Claude Enterprise members' requests for a higher spend limit. The result of `.list` works directly in a `for` loop, while `.retrieve` takes an `slir_` ID and calls `GET /v1/organizations/spend_limit_increase_requests/{id}`. An Enterprise Admin API key with the `read:spend_limits` scope covers both.

```python
client = anthropic.Anthropic()

increase_requests = client.beta.organization.spend_limits.increase_requests.list(
    status=["pending"], limit=50
)

for increase_request in increase_requests:
    print(f"{increase_request.id}: {increase_request.status}")
```